A school yearbook tool writes captions in a bouncy mascot voice set by its standing instructions. For the memorial page, the developer needs one run with those instructions removed, and wants it on Claude Sonnet 5.6.

Both changes fit in one Python call to Claude Managed Agents (beta). An `agent_with_overrides` object adjusts an agent's configuration for a single session. Passing `"system": None` clears the system prompt, and `"model": {"id": "claude-sonnet-5-6"}` swaps the model.

```python
memorial_session = client.beta.sessions.create(
    agent={
        "type": "agent_with_overrides",
        "id": agent.id,
        "model": {"id": "claude-sonnet-5-6"},
        "system": None,
    },
    environment_id=environment.id,
)
print(memorial_session.agent.model.id, memorial_session.agent.system)
```

Leaving `system` out would inherit the mascot prompt. The model swap replaces the whole `model` object, so the agent's `effort` and any `inference_geo` pin don't carry over unless restated. On Amazon Bedrock, most session samples need changes.